**Review comments on a refusal-handling proposal**

The proposal covers an agent on Amazon Bedrock that runs on Claude Opus 5.5 (`claude-opus-5-5`) and retries refusals on Claude Opus 4.8. It relies on fallback credit, the beta feature that lets a retry redeem a refusal's credit token to avoid paying again to cache the conversation.

**Model choice: fine.** `claude-opus-5-5` is supported. If the team switches later, the other supported IDs are `claude-opus-5-6`, `claude-opus-5`, `claude-sonnet-5-6`, `claude-sonnet-5-5`, `claude-fable-5-2`, `claude-fable-5-1`, `claude-fable-5`, `claude-mythos-5-2` and `claude-mythos-5-1`.

**Platform: add the binding rule.** The proposal talks about workspaces, which Amazon Bedrock doesn't have. On Bedrock and its bedrock-runtime variant the token is bound to the caller identity, as it is on Claude Models on Google Cloud (Google managed). The beta also runs on the Claude API, Claude Platform on AWS, Claude Models on Google Cloud (Anthropic managed) and Microsoft Foundry.

**Savings estimate: correct, but narrow its label.** For 100,000 tokens read from the Claude Opus 5.5 cache, with an equal count on Claude Opus 4.8, the retry pays $0.05 for them with the token (cache reads at $0.50 per million) and $0.625 without it (5-minute writes at $6.25 per million). Mark these as Claude Opus 4.8 rates, covering only the cached tokens.

**Restarting from scratch: please change.** The plan throws away partial answers. Continue from them when possible, so Claude Opus 4.8 writes just the remainder and completed server tools aren't billed over again. The estimate should then count the returned partial response as normal input.